Tome, at the time of Anthropic's case study, saw an opportunity to close the loop between research, strategy and execution. The company envisioned starting with deep research capabilities powered by Claude. From there it envisioned expanding to help sales teams through the entire journey, from identifying opportunities to creating compelling presentations and understanding prospect engagement.